A podcast hosting company wants Claude to work on the code of its audio transcoder. The developer's script adds that GitHub repository to the team's configuration, and the request is rejected.

The script calls the Claude Tag API, a beta for Claude Enterprise organizations only, and the configuration is a Bundle, which holds instructions, repositories, plugins, credentials, and domain entries. The response has status `400`, the code `repository_not_available` in `error.details.error_code`, and this message:

```text
an entry names nothing that Claude's GitHub App reaches in a GitHub organization connected in claude.ai; `details.repositories` lists each one
```

An added repository entry triggers this error, meaning an entry that a current read doesn't show in the same list. The developer reads `error.details.repositories` for the rejected entries and checks each against the connection in claude.ai and the App's installation.